A Claude Enterprise smart report groups a team's work in Claude into workstreams and shows the spend for each one. It also shows the deliverables that were produced and the most common points of friction. Anthropic's October 2026 description of the feature gives two examples of such friction: a missing connector and a failed tool call.